# Worked example: reading the log from a Claude Code tool-timing hook

A team records each tool call with a `PostToolUse` command hook, which Claude Code runs after a tool completes. The script stores `session_id`, `tool_name`, `tool_use_id` and `duration_ms` from the JSON on stdin. The same input offers `transcript_path`, `cwd`, `permission_mode` and `hook_event_name`. Four oddities turn up.

**A call shows `"duration_ms": 12`, yet the developer waited on a prompt.** The number covers tool execution only, in milliseconds. Permission prompts and `PreToolUse` hooks are excluded. The field is also optional, so the script has to cope with its absence.

**One parser doesn't fit every row.** The schemas of `tool_input` (arguments sent) and `tool_response` (result returned) vary by tool. MCP tool calls carry an additional `mcp_server` object.

**`tool_response` is sometimes a string.** The hook is deployed through managed settings, and in the main conversation such hooks also run after some failed calls. For a failed call, `tool_response` is the error text.

**Interrupted turns are missing on some machines.** Before v2.1.319, hooks didn't start once a message interrupted the turn, and a running hook was stopped. On later versions, when `Ctrl+Enter` ends the turn while a tool is running and the tool finishes, the hooks run on its result with 10 seconds to complete. Gaps can remain, because `Ctrl+Enter` acts as `Esc`, which cancels the hooks, in some cases. That happens, for example, with a `!` command queued ahead of the messages, or with background tasks disabled through `CLAUDE_CODE_DISABLE_BACKGROUND_TASKS`.